**Ask the platform desk: "Can my batch job warm the cache for the morning shift?"**

*We run a nightly Message Batches job on the Claude API. Our daytime ticket-routing assistant always forces a tool call. I'd like to add a copy of the daytime request to the batch, with `max_tokens` set to 0, so the prompt cache is warm when staff arrive. Will that work?*

It will fail for two separate reasons.

The batch is the first obstacle. A `max_tokens: 0` request pre-warms the prompt cache by running prefill and returning without an answer, but it is not permitted inside a Message Batches request. The API responds with `invalid_request_error`. Send the warm-up as an ordinary request of its own, for example at worker boot or at the start of the shift.

The forced tool call is the second. A zero-token request cannot carry a `tool_choice` of `{"type":"tool"}`, and changing it to `{"type":"any"}` does not help, because both values produce the same error. Remove the forced choice from the warm-up. Put `cache_control` on the last block that the warm-up shares with the real request, which is the system prompt or the tool definitions, and not on the placeholder user message.

While editing the copy, check it against the remaining conflicts. Besides batching and forced tool use, `max_tokens: 0` is rejected with these three settings:

- `stream: true`
- `output_config.format`
- `thinking.type: "enabled"` (extended thinking)

That makes five rejected combinations in all, each reported as `invalid_request_error`. After the first real request of the morning, read `cache_read_input_tokens` to see whether it used the entry that the warm-up wrote.